**Requests landing in `us-east5` on Agent Platform with Claude Code 2.1.332**

On Google Cloud's Agent Platform, background requests and requests using the `sonnet` alias are sent to `CLOUD_ML_REGION` or `us-east5` if the only Sonnet region variable set is the `4_5` one. The reason is that Claude Code 2.1.332 switched these requests to a different variable. The one it reads for their region is `VERTEX_REGION_CLAUDE_5_5_SONNET`.